**Staging for files uploaded from Claude to an MCP server**

Staging is the location where a file uploaded through a Claude connector waits before the tool runs. With the experimental File Uploads and Downloads extension (`io.modelcontextprotocol/files`), each upload target URL should point at its own randomly named place in staging. That place takes one write and enforces the size that Claude declared for the file. Claude calls the tool twice during an upload, and a staged file should stay hidden from users until the second call succeeds.